Writing a runbook for a library's book-recommendation bot, a developer leaves a blank after "connection to our bucket is tested every ___" and plans to add a note that an unchanged status means all is well.

For customer-owned storage in Enterprise Frontier Safeguards (EFS), a beta feature, the blank reads "day." Anthropic runs one check before a workspace uses the bucket for the first time. From then on it checks once a day, covering every bucket that a workspace uses and every bucket marked **Draining**, the status for one that a workspace used earlier but none uses now.

The planned note should be dropped. A daily check can be inconclusive, and in that case the status stays the same and the last-checked time doesn't move, even when the bucket has stopped working.